`ant beta:sessions create` starts a Claude Managed Agents session from Anthropic's `ant` CLI. The agent's ID goes in `--agent`, the environment's ID in `--environment-id`, and a label in `--title`. Adding `--transform id -r` reduces the output to the bare session ID, so command substitution can store it in a shell variable. In the example, `AGENT_ID` and `ENV_ID` already hold the IDs of an existing agent and environment.

```sh
SID=$(ant beta:sessions create --agent "$AGENT_ID" --environment-id "$ENV_ID" --title "Task" --transform id -r)
```